Automating spend management in Claude Enterprise starts with deciding whether the job reads usage data or changes a limit. A script that needs to set the spend cap for an individual member calls for the Spend Limits API. A script that needs to pull usage figures, for example for reconciliation or chargeback, calls for the Analytics API, whose role is reading usage rather than setting caps.